**Reference entry: `anthropic.advisor`**

`anthropic.advisor` is the name that Claude Managed Agents (beta, header `managed-agents-2026-04-01`) reserves when an agent's `advisor` setting is enabled. The advisor is a model that the session's primary thread consults for guidance during a turn. Advisor models are not available on Amazon Bedrock.

**What it names.** Every consultation gets a thread with this name. The platform spawns the thread, and the thread terminates itself when the consultation is complete.

**Where it appears.** The table lists the events of a consultation in their typical order.

| # | Event | Field that holds the name |
| --- | --- | --- |
| 1 | `session.thread_created` | `agent_name` |
| 2 | `session.thread_status_running` | `agent_name` |
| 3 | `agent.thread_message_received` (the advice, delivered to the primary thread) | `from_agent_name` |
| 4 | `session.thread_status_idle` (`stop_reason: end_turn`) | `agent_name` |
| 5 | `session.thread_status_terminated` | `agent_name` |

The order is typical, not promised. Event 3 can come after events 4 and 5, so an idle or terminated advisor thread does not tell you that the advice has arrived.

**Where it must not appear.** The advisor is not an entry for the `predefined_agents` list of `subagents` or of `workflows`. It is configured only through its own setting. While that setting is enabled, a request that places an agent literally named `anthropic.advisor` in either list fails with a 400 validation error.

**Related feature.** The Messages API offers the advisor as a server tool, where advice comes back in `advisor_tool_result` blocks. Managed Agents uses the thread events above instead, and its `advisor` setting lacks the `max_uses`, `max_tokens`, and `caching` fields.